Finding oneself downgraded from Admin or Owner to the User role in a Claude or Claude Console organization, right after changing JIT or SCIM provisioning settings, has a known cause. The person doing the configuration was not in any Identity Provider group mapped to an Admin or Owner role, so their permissions dropped. The setting involved is Enable group mappings, found in the User provisioning section.